A platform engineer at a game studio has written an in-house guard plugin for Claude Code. He wants it to see every event before anything else does, while keeping the built-in protection that stops developers' own plugins from touching company policy.

That protection is the `sec-default` mod, and its position is his to choose. When managed settings define `prependPlugins`, the list becomes the whole prepend tier, the organization's slots ahead of the plugins a person installs. Nothing is added to it automatically. He names `sec-default@builtin` at the position he wants, or leaves it out. With a made-up plugin name standing in for his guard, the setting looks like this:

```json
"prependPlugins": ["acme-guard@acme-tools", "sec-default@builtin"]
```

Here the guard comes first and `sec-default` second. If he listed only his own plugin, he would be leaving `sec-default` out of the prepend tier.